Linked billing is a beta feature that Anthropic announced on November 17, 2026. It lets a product built on the Claude API bill a customer's usage to that customer's own Claude Platform organization, and the customer has no API key to paste. Two conditions must hold. Both organizations, the product's and the customer's, have to pay Anthropic directly, and the customer's admin has to approve the link.